Releases 0.18.0 and earlier of self-hosted Claude Managed Agents ignore two access limits: an environment's own list of hosts, and any changes to what a role may do. A rollback to one of these releases needs a change outside the old configuration files. Enforce those limits in your firewall or identity provider.